Users waiting on a long Claude API agent task care about minutes as well as money. One prompt-level change improved both in Anthropic's published runs, which ended earlier and had a lower cost per task, at the price of a slightly lower score. That price has to be checked on the workload's own eval before adoption. The change is the elapsed-time lever: stating to Claude that time matters and displaying how much has passed.